**Comparison: metric tools and workflow tools in Orion by Gravity**

Orion by Gravity, a plugin that can be added to Claude from the Claude marketplace, is presented there as an autonomous AI analyst from which users get insights. Its listing argues that a company's own data tells only half the story, and it claims that Orion links business metrics to external data sources. Metrics also form one of the families of tools, the named operations that the plugin provides. Workflows form another, and the two families have nearly parallel names.

| Name pattern | Metric tools | Workflow tools |
|---|---|---|
| Listing | `list_metrics` | `list_workflows` |
| Getting | `get_metric` | `get_workflow` |
| Results | `get_metric_results` | `get_workflow_results` |
| Insights | `get_metric_insights` | none listed |
| Action verb | `execute_metric` | `run_workflow` |

Two differences stand out. The metric family has five tools and the workflow family has four, because `get_metric_insights` has no workflow counterpart on the listing.

The action verbs also differ. A metric takes the verb "execute" in `execute_metric`, while a workflow takes the verb "run" in `run_workflow`, so the two names cannot be derived from one another by swapping the noun.

Both families use the plural noun in the `list_` name (`list_metrics`, `list_workflows`) and the singular noun in every other name. The marketplace page supplies names only and does not explain how Orion defines a metric or a workflow.